**The advisor's `model` must support async tools**

The advisor tool has a `model` setting, and async tools in the Claude Messages API place a condition on it. Whenever the request has the wait tool, a running result or a late result, the model named for the advisor must itself support async tools. If it doesn't, the request returns a 400 error. Any one of the three items is enough for the condition to apply. With a suitable `model`, the advisor tool is supported.